**Q: When my Python MCP client gets a log message from the server, what does my handler actually receive, and where's the text?**

The handler, called a logging callback in the Python SDK for the Model Context Protocol (MCP), is an async function that receives one `LoggingMessageNotificationParams` object. The log message itself is in that object's `data` attribute. A minimal callback that prints each message looks like this:

```python
async def logging_callback(params: LoggingMessageNotificationParams):
    print(params.data)
```

If a server tool runs `await context.info("Writing report...")`, this function prints that message on the client side. To activate it, pass the function when creating the session, as in `ClientSession(read, write, logging_callback=logging_callback)`.